Keeping pipeline data current by updating sales records is one of the jobs a Claude marketplace connector says it can help with. Following deal stages and sales activities is another, as is looking after tasks, notes and follow-ups. The connector making these claims in its listing is Bigin by Zoho CRM, referred to there as the Zoho Bigin connector.